The `key` action in the Claude API's beta browser toolset, which presses a key or key chord, accepts common key names. The reference gives four as examples of supported names, spelled as follows:

```
Return
Tab
Escape
BackSpace
```

These four are offered as examples of common names and are not presented as a complete list of what the action supports.